Getting requests onto the newer Fable model is quick; confirming that they still work takes longer. History editing, model switching, computer use, the advisor tool and evals all need a check after an upgrade from Claude Fable 5.1, because several of them involve breaking changes. Those checks follow a one-line edit in Python, where the old assignment `model = "claude-fable-5-1"` gives way to the Claude API ID for Claude Fable 5.2:

```python
model = "claude-fable-5-2"
```